"Be ruthless about signal" opens the final paragraph of the Field monitor prompt in Claude Managed Agents, and it tells the agent to filter hard. Two examples in the prompt define the line. On the noise side is a paper that restates a known result with a new benchmark. On the signal side is a blog post that says "we shipped this in prod and here's what broke".